**Q: Once the demand triage is done, is there a to-do list so nothing gets dropped? What's on it?**

There is. The triage template of the `/demand-received` skill in Anthropic's claude-for-legal litigation-legal plugin ends with an "Immediate actions" checklist of five items. It records whether a legal hold was issued, whether a matter was created in the log, which counsel was assigned, whether insurance was tendered, and who received an internal escalation and when, with the GC, CFO or business lead named as the recipients. For the first item, if no hold has been issued, the template says to run this command, where `[slug]` stands in for the actual slug:

```
/legal-hold [slug] --issue
```